# Annotated listing: one Python call that reads an invoice

The program below uses the Anthropic Python SDK and structured outputs, the Claude API feature that makes a response follow a JSON schema sent with the request. The numbered comments match the notes underneath.

```python
import anthropic
from pydantic import BaseModel  # (1)


class LineItem(BaseModel):
    description: str
    quantity: float
    unit_price: float


class Invoice(BaseModel):
    invoice_number: str
    date: str
    total_amount: float
    line_items: list[LineItem]
    customer_name: str


client = anthropic.Anthropic()
invoice_text = """
Invoice #12345
Date: 2024-01-15
Customer: Acme Corp
2 widgets at $150.00 each
1 setup fee at $200.00
Total: $500.00
"""  # (2)

response = client.messages.parse(  # (3)
    model="claude-opus-5-6",  # (4)
    max_tokens=4096,
    output_format=Invoice,
    messages=[
        {"role": "user", "content": f"Extract invoice data from: {invoice_text}"}
    ],
)

print(response.parsed_output)  # (5)
```

1. Pydantic's `BaseModel` is the base class for the models that describe the wanted output. Every field name and type is declared in these classes.
2. The invoice is ordinary text with no markup. It travels in a single user message, preceded only by the words "Extract invoice data from:". The message does not need to list fields, because the Pydantic model already does.
3. `client.messages.parse()` is the SDK method for schema-driven extraction. It accepts the Pydantic class through `output_format`.
4. `claude-opus-5-6` is one of seven Opus models that support structured outputs. The other six are `claude-opus-5-5`, `claude-opus-5`, `claude-opus-4-8`, `claude-opus-4-7`, `claude-opus-4-6` and `claude-opus-4-5-20251101`.
5. The extracted values are read from the `parsed_output` attribute of the response.

A useful way to read the listing is to separate its two inputs. The `messages` argument carries what Claude should read, and `output_format` carries the shape that the answer must take. A developer who wants a different set of fields edits the `Invoice` class, and a developer with a different invoice replaces `invoice_text`.